Claude in Chrome is an extension for the Chrome browser that lets Claude work directly with web pages on your behalf. It can read a page's content, click, type, and navigate sites. Given a calendar-prep request, for example, it can open Google Calendar, look at who is attending each meeting, and move over to Gmail to search for related threads. Whether it asks before visiting a new site depends on the permission mode you have set.